**What can see or act on a Claude-made Android widget**

Anything a widget displays is readable by the home screen app that hosts it, and that app can also press the widget's buttons. Links normally bring up their address and a prompt first, except that one pointing to an allowed site may open immediately. Outgoing data can be reviewed by Claude even when the user hasn't tapped anything; these reviews are called safety checks and use part of the plan's usage limits. All of this describes custom home screen widgets in Claude for Android (beta; Pro, Max, and Ultra plans).